The workspace list endpoint of Claude Platform's Rate Limits API returns only overrides by default, meaning values stored for that workspace. A group left out of that default response has no override and inherits the organization-level limit. Inherited values are visible in two ways: add `include_inherited=true` to the workspace request, or query the organization endpoint. With that parameter on, absence has just two causes: the group doesn't apply to the workspace, or the organization has no limit set for it.

```python
import anthropic

client = anthropic.Anthropic()  # Python SDK, Admin API key

rate_limits = client.organization.workspaces.rate_limits.list(
    "wrkspc_01JwQvzr7rXLA5AGx3HKfFUJ",
    include_inherited=True,
)
```